**Why a Claude Tag request left no event**

A request to the Claude Tag API (beta, Claude Enterprise only) can leave no trace in the Activity Feed for ordinary reasons. It may have been a `GET` request, or it may have been refused before anything was stored. It may have changed nothing, although such a request falls outside this exclusion when it sends a secret. The remaining cause is timing: recording happens only while the organization has the Compliance API on, so changes from before its first activation, or from a period when it was off, are absent.